**`axt-verify` began exiting with status 1 the day Anthropic switched the transparency log key. How do I clear it?**

Upgrade and run the matching release. Each `axt-verify` release has its keys built in, and one that lacks the key in use fails with exit status `1`. The failure goes away once you run the release carrying the new key. Anthropic publishes that release on the switch date, the day a new key replaces the ECDSA key for the Access Transparency log (beta, read through the Claude Compliance API), so schedule the upgrade for that date. Teams maintaining their own verifier work to an earlier deadline: they add the new fingerprint and its switch date before the date arrives.